**If two of my modules each call `ZoomVideo.createClient()`, I get two separate Zoom Video SDK clients, correct?**

No, both modules get the same object. The client in the Zoom Video SDK for Web is a singleton, so calling `createClient()` multiple times returns the same instance. That is how the video-sdk skill of the partner-built Zoom plugin, in Anthropic's knowledge-work-plugins repository, describes it, and the skill also calls this step the entry point for the entire SDK.

`ZoomVideo` is the default import of the `@zoom/videosdk` package. When you also need the `VideoQuality` values used for rendering video, add them as a named import:

```javascript
import ZoomVideo, { VideoQuality } from '@zoom/videosdk';

const client = ZoomVideo.createClient();
```

Without `VideoQuality`, the line is simply `import ZoomVideo from '@zoom/videosdk'`.